Comparing results fairly is the goal at a language-tutoring company, where a Go test harness replays fifty sample lessons against an agent. The harness passes only the agent's ID, so nothing in the request says which revision of the agent is under test.

Claude Managed Agents lets a session name an exact agent version. In the Go SDK, `anthropic.BetaSessionNewParamsAgentUnion` has a plain `OfString` variant for an ID alone and a typed `OfBetaManagedAgentsAgent` variant that carries both ID and version:

```go
Agent: anthropic.BetaSessionNewParamsAgentUnion{
    OfBetaManagedAgentsAgent: &anthropic.BetaManagedAgentsAgentParams{
        ID:      agent.ID,
        Version: anthropic.Int(agent.Version),
    },
},
```

With this value in every `client.Beta.Sessions.New` call, all fifty sessions are tied to the same version. The field name depends on the SDK release: Go SDK 2.16.0 and earlier call it `OfBetaManagedAgentsAgents`, with a trailing `s`, so the developer checks which release the harness uses.